Managers who have been trained on a review process need a tool that follows the same sequence, and an administrator would like to write that tool only once. Two choices in a Claude Cowork prompt achieve this. Listing gathering input, scoring and drafting in that order aligns the result with the existing cycle instructions. Asking for a skill, in this case /manager-review, yields a reusable process that all managers inherit.